**Vaults and session credentials in Claude Managed Agents**

A vault holds credentials for Claude Managed Agents sessions. Use an existing vault or make one with `vaults.create()`, then call `vaults.credentials.create()` once for each MCP server that the agent declares. API keys that the job uses go in as `environment_variable` credentials. Each repository mount additionally needs its `authorization_token`. All of these are collected at session setup, after the agent config has been settled.